A site reliability engineer, Hamid, reads that code can now be checked continuously without anyone launching a scan. He wants to try it on his team's repositories and wonders whether he qualifies and who has to switch it on.

Anthropic's October 21, 2026 changelog entry on Claude Security answers both questions. The continuous-scanning version, which follows repositories as the code changes and stays on each finding until it is fixed, was released in public beta for Claude Enterprise customers. Admins enable it, and they do so in the admin console. Hamid therefore needs to confirm that his organization is on Claude Enterprise, and then, since he is not an admin himself, ask one to turn Claude Security on there. He should describe it to his team as a beta release.